The judge in the end-to-end evaluation of the Claude Cookbook guide "Retrieval augmented generation" (published July 2, 2024) is a model that grades the retrieval augmented generation (RAG) system's output. For each question it compares the Generated Answer with a reference called the Correct Answer. Its verdict has two parts inside `<content>` tags, a written explanation and a value of true or false:

```xml
<content>
<explanation>The Generated Answer is correct. ...</explanation>
<is_correct>true</is_correct>
</content>
```

Claude 3.5 Sonnet served as the judge in the recorded run, and Claude 3 Haiku generated the answers.